Hannah builds a Claude Code plugin marketplace on her Windows laptop and types folder locations the way she always does, with backslashes. Teammates on macOS and Linux report that installation is refused because the entry path `does not stay inside the marketplace directory`.

On macOS and Linux, Claude Code refuses an entry path that has a backslash anywhere after the leading `./`. As the marketplace maintainer, Hannah writes each entry's `source` as a plain relative path with forward slashes:

```text
./plugins/my-plugin
```

She also avoids absolute paths, network-style paths and paths that climb out of the marketplace with `..`, since Claude Code refuses those too. If a `source` path crosses a symlink, she keeps that link pointed inside the marketplace directory.